**Q: How many levels of nesting does Saga have?**

Four. Saga — Project Tracker for AI Agents, a Jira-like tracker plugin in the Claude marketplace, arranges work as Projects > Epics > Tasks > Subtasks. Projects sit at the top, epics come under projects, tasks come under epics, and subtasks form the lowest level. The plugin's listing calls this a "full hierarchy." Each of the four levels has its own creation tool in Saga: `project_create` for projects, `epic_create` for epics, `task_create` for tasks and `subtask_create` for subtasks.